# Questions and answers on access_policies side effects

These answers concern the Claude Office add-in's `access_policies` setting, the list of allow and deny statements described by the claude-for-msft-365-install plugin in anthropics/financial-services.

**Does denying `skills.authoring` stop skills from running?** No. It gates creating, editing and uploading skills. Skills provisioned by an admin still run.

**Does denying `web_search` disable code execution?** Code execution is unaffected. The slug covers the built-in web search and web fetch tools and the user-facing web-search toggle.

**What do the other basic slugs cover?** `addin.access` is the kill switch that decides whether the add-in runs on the open document, `file.upload` decides whether a file may be attached to the conversation, and `thumbs` covers thumbs up/down feedback with its follow-up prompt.

**Where do users land when a permission mode is denied?** Denying `permission_mode.dangerously_always_allow` removes the "Dangerously always allow" button and the "Skip all permissions" mode it leads to, moving those users to "Accept all edits". If `permission_mode.accept_all_edits` is denied as well, they go to "Ask before edits". That second slug gates both "Accept all edits" and "Skip all permissions", sends users of either back to "Ask before edits", and leaves connector (MCP) "Always allow" choices alone.

**Why was an old `.doc` refused as an attachment?** When any statement targets `uploaded_file`, unreadable labels fail closed. Legacy `.xls`, `.ppt` and `.doc` files and Purview-encrypted packages are refused, and legacy files need converting before upload.

**Why did a rule stop matching after a label was renamed?** A `mip_label_name` rule compares the display name exactly, including case and whitespace, as the labeling client wrote it in the user's locale. The plugin's access-policies command advises matching on GUIDs and keeping names for parent label groups.